Before a customer's Claude organization can pay for the Claude usage in a developer's product, three things must be in place. That organization has to pay Anthropic directly. The product's back end has to receive tokens from an identity provider. The developer also has to have an OAuth app, the product's registration with Anthropic. These are the prerequisites for Linked billing, part of Claude Platform OAuth (beta).